**I was planning to have our Inference hooks server answer `{"action": "block"}`, or just throw a 500 when something looks bad. Either one stops the request, yes?**

Neither counts as a deny. For Inference hooks (Claude Enterprise organizations only), anything other than HTTP 200 with a parseable verdict is a webhook failure. That includes every non-200 status and any `action` value other than `allow` or `deny`.

On a webhook failure, your organization's failure handling setting applies instead of a verdict. That setting determines whether the request is blocked or proceeds without inspection, so the content you meant to stop could go through. To reject something, have your AI security server return status 200 with this body:

```json
{
  "action": "deny"
}
```